**Q: I've written plenty of Claude Tag prompts, but never an out-of-office one. What does a good one look like?**

Address it to `@Claude` in your own Slack channel, name the person covering, give the state of each piece of work, and close with the instructions for your absence:

```text
@Claude I'm out next week and Marta is covering. Where things stand: the billing migration is waiting on legal, the dashboard rebuild is paused until the design review closes, and the onboarding runbook is pinned in this channel. Leave the pricing config alone until I'm back. While I'm out, when anyone asks here, answer from this message and the channel's history. Pause this channel's scheduled posts until I say I'm back.
```

The last two sentences tell Claude what to answer from and stop the channel's routines. Pin the message once it's posted.